**Q: Is fast mode an option on Claude Mythos 5.2? And is it a free toggle?**

Yes to the first, no to the second. Claude Mythos 5.2 supports fast mode, which delivers faster output in Messages API requests and is billed at premium pricing. The base rates of $8 per million input tokens and $40 per million output tokens are therefore not the figures to budget with when you use it. Fast mode suits cases where you want to stay on Claude Mythos 5.2, whose comparative latency is rated Moderate, and output speed is worth the added cost. The model is available only to organizations verified through Anthropic's verification programs.